Tom maintains a cleanup job for a university research group. The network sometimes drops midway, so before each retry his code checks a local file to see whether a given bot was already taken out of the workspace. He fears that a second removal would fail.

The bookkeeping isn't needed. In the Claude API, Delete Service Account Workspace Member (`DELETE /v1/organizations/workspaces/{workspace_id}/service_accounts/{service_account_id}`) is idempotent, meaning a repeat call is safe: it returns 200 even if the service account's membership was already removed. Tom can resend the request with his `org:admin`-scoped OAuth access token.

Two cases still deserve handling. An archived workspace returns 400, and a 200 against the implicit default-workspace membership is a no-op that leaves the membership in place.